The code execution tool on Claude Platform on AWS runs code inside Anthropic's managed sandbox. It sits alongside the full set of tool use capabilities, all of which are available on the platform. Thinking features carry over too: adaptive thinking and the effort parameter accept the parameters they accept on the Claude API, and extended thinking does likewise on the models that support it.